The hiring-screener skill in Anthropic's Small Business plugin describes the interview invitation as a short message whose point is to get a time on the calendar, not to sell the job yet. It carries four things: that the candidate is moving forward, what the interview is (who, how long, in person or a call), two or three specific time options, and anything to bring, such as a license, references or tools. The skill's sample invite describes "about 45 minutes with me at the shop on Vernon" and lists three slots.